A Claude Console organization can view its past API consumption and spending in the browser, at `platform.claude.com/spending/api-usage` for usage and `platform.claude.com/spending/cost` for cost. Similar historical data can also be retrieved from code, at a granular level. Usage comes from the endpoint `/v1/organizations/usage_report/messages`, and cost comes from the endpoint `/v1/organizations/cost_report`. These two endpoints are collectively called the Usage and Cost API, which is a legacy part of Claude Platform.